Reading the actual text of one memory that a Claude Managed Agent saved starts with a `memory_id` or `memory_version_id` copied from the store's list output. No extra flag is needed to see the text, since `--view full` is the default and fills in `content`. With `$MEM` holding the memory store's ID, as in Anthropic's "Agents that remember" workshop, an entry is fetched by `ant beta:memory-stores:memories retrieve --memory-store-id "$MEM" --memory-id <mem_...>`. A specific version in the edit history is fetched by `ant beta:memory-stores:memory-versions retrieve --memory-store-id "$MEM" --memory-version-id <memver_...>`.